An inventory-forecasting vendor uses Claude through a cloud provider, and its admin needs to accept the **Platform Zero Data Retention terms** in order to offer zero data retention (ZDR) to eligible retailers. The link that a friend used for a Claude API organization isn't the route for this setup.

The way into the Verification Portal depends on where the organization that creates the user profiles is:

- **Claude Platform on AWS:** sign in to the Claude Console from AWS with the **Admin** role.
- **Claude Models on Google Cloud (Anthropic managed):** open the Claude Console from Google Cloud.

The next step is the same for both. On the Grants or Programs page (https://platform.claude.com/settings/grants), the admin clicks **Open Verification Portal**. The terms are then accepted under **Programs**.